**When I curl the Idira SWA discovery document, should I send my Secrets Manager token? And what am I looking for in the JSON?**

Send no credentials, and run the request from outside your own network. The test confirms that Anthropic can fetch your Secure Workload Access (SWA) trust domain's public keys for Workload Identity Federation to the Claude API. Use your own `oidc_discovery_url` value:

```bash
curl -sS "https://acme.secretsmgr.cyberark.cloud/api/swa/trust-domains/prod.example.com/.well-known/openid-configuration"
```

Two checks follow. The `issuer` in this OpenID Connect discovery document has to match your issuer URL exactly. Then request the URL given in `jwks_uri`, under the same conditions, and confirm that `keys` isn't empty.